**If I attest a control that Security posture lists as Descriptive, will that turn it into Passed?**

It won't. Descriptive (`descriptive`) means that the control is not rated, and an attestation, a person's recorded statement about the control, does not give it a rating.

Three groups of controls in claude.ai Security posture receive this result:

- information-only controls, such as `allowed_invite_domains`, which have no recommended value
- controls that do not apply
- controls that could not be read

Because the result spans all three groups, `descriptive` does not always point to an information-only control. It may instead mark a control that could not be read. In any of these cases, treat it as neither a pass nor a failure.